On Microsoft Foundry, Claude Opus 5.6 is hosted only on Anthropic. Using it takes a new Claude Opus 5.6 deployment, whose name is then sent as the model ID. If the deployment being replaced is hosted on Azure and runs Claude Opus 5.5, Claude Opus 5, Claude Opus 4.8, Claude Sonnet 5, Claude Sonnet 5.5 or Claude Sonnet 5.6, the switch changes where prompts are processed.